Farid wrote a translation plugin that builds up a glossary file next to its own code. After a colleague published a fix to a different plugin, translators found their glossaries gone, along with a few edits that one of them had made to the plugin's files.

Both plugins come from the same plugin marketplace, the `marketplace.json` catalog that Claude Desktop on 3P keeps in sync on each device. A marketplace update can replace the folders of all the marketplace's plugins on the device, so a release aimed at one plugin can affect the rest. Changes that a user made to files in those folders are then lost, and so are files that a plugin saved in its own folder.

Farid changes the plugin to save its glossary somewhere else, such as in the user's home folder.